# A debugging conversation about a finished workflow run

Two engineers are examining a Claude Managed Agents session (beta). Its workflow run, the server's execution of a program written by the primary thread's agent, created several session threads.

**Mara:** My log of the primary stream has `session.thread_created` with a `workflow_run_id`, then running, idle and terminated events for each run thread, plus the `workflow_run.*` events. I can't see what any thread was asked to do.

**Idris:** The prompt doesn't leave the run thread's own stream. Tool calls needing our client get cross-posted to the primary stream, but the prompt isn't.

**Mara:** I searched the thread for `agent.thread_message_sent` and found no prompt.

**Idris:** Those names depend on the stream you're reading. "Sent" means this thread sent something, and "received" means something came in from another thread. Look for `agent.thread_message_received`. A task that the primary agent delegates to an ordinary subagent appears under that name on the child's stream as well.

**Mara:** The thread has ended. How do I read its past?

**Idris:** List its events. In Python this returns the complete history:

```python
for event in client.beta.sessions.threads.events.list(
    thread.id,
    session_id=session.id,
):
    print(f"[{event.type}] {event.processed_at}")
```

**Mara:** And which event contains the value the thread gave back to the workflow?

**Idris:** There isn't one. `session.thread_status_terminated` on the primary stream tells us the thread is done, and no event records the returned result. Our status page can mark the thread complete from that event, but it can't display a return value taken from events.